A trainer at a logistics firm makes new onboarding forms and knowledge checks every quarter. Before she adds anything to Claude, she wants to see which named tools deal with building and changing forms, so that she can tell whether her routine is covered.

The Jotform connector for Claude lists eight tools of this kind on its marketplace page:

```
create_form
edit_form
create_quiz
clone_form
create_smart_pdf_form
open_form_builder
display_form
assign_form
```

Judging by the names, `create_form` and `create_quiz` match her new material, while `edit_form` and `clone_form` concern forms that already exist. The marketplace page gives these tools by name only, with no parameters. The way of working that it describes is conversational: she says what she wants to collect, Jotform generates a complete form, and she refines it by talking.